Once a quarter, a bug-bounty platform re-scores its archive of old submissions. The script loops through them one request at a time, nobody is waiting on the results, and finance has asked why the job costs what it does.

On Claude Mythos 5.2, input is $8 per million tokens and output is $40 per million tokens, the same rates as Claude Fable 5.2. If a run uses 30 million input tokens and 5 million output tokens, the base cost is $240 plus $200, or $440. The Batch API, which takes requests as a batch in place of synchronous Messages API calls, discounts both input and output by 50%. That makes the effective rates $4 and $20 per million tokens and brings the same run to $220. Claude Mythos 5.2 (`claude-mythos-5-2`) is open only to organizations verified through Anthropic's verification programs.